**Evals for Agent Skills**

Structured evaluations, called evals, are tests that an Agent Skills author runs to check the quality of a skill's output. They answer three questions: whether the skill works reliably across varied prompts, whether it holds up in edge cases, and whether it performs better than having no skill at all. The results also form a feedback loop, so the author can improve the skill systematically. This way of working is known as eval-driven iteration.